A warehouse shift-handover assistant chats with supervisors all night. A summary of the chat is being written off to the side, and a code reviewer wants to know what the main loop is allowed to do to the message list until that summary returns.

For background compaction, a beta Claude API feature (`compact-2026-09-04`, select models) in which the summary request runs alongside the conversation, three rules cover the waiting period:

1. Each new turn is appended to the full history.
2. Messages already in the history are not edited.
3. No further compaction request starts until the pending one has been swapped in or has failed.

A response counts as failed when its `stop_reason` is anything other than `"compaction"`. After a swap or a failure nothing is pending, so the assistant is free to launch a new compaction request.